Update Google-Managed Data Controls, a beta Claude API endpoint for a user profile's settings on Google Cloud's Agent Platform, applies partial updates. Its request body has two optional parameters: `cmek`, the customer-managed encryption key control, and `storage`, the customer-owned storage control. A request sends `cmek`, `storage`, or both. Any control omitted from the body stays as it is, and any region omitted within a control also stays as it is.